One step in setting up Google Cloud KMS encryption on Claude Platform has no way back: the workspace keeps the key it receives, with no option to detach or swap it. Should that key be deleted, recovery of the protected data is impossible for Anthropic. The step in question is attaching a customer-managed encryption key (CMEK) to a workspace.